Renée, an Owner of her publishing house's Claude Team organization, wants colleagues with seat questions to reach IT. She first thinks of pasting the link to the company's ticket form, then considers the address of her colleague José, which contains an accented letter.

The setting she needs is the internal help contact, available on Claude Team and Enterprise plans, which tells members whom to contact about access, seats, and features the organization manages. Its Email field has two limits that rule out both ideas. The contact must be an email address, not a link, and the address can't include accented or non-Latin characters. A shared inbox is allowed, so the IT help desk's address works well. She enters it in Email in the Internal help contact section, checks it carefully because no confirmation email is sent, and clicks "Save changes."